The `compaction` block, the summary returned by threshold compaction in the Claude Messages API (beta), must be sent back on later requests for the conversation to continue with the shortened prompt. Appending the whole `response.content` as an assistant message is the simplest way. In the Python SDK:

```python
client = anthropic.Anthropic()
messages = [{"role": "user", "content": "Help me build a website"}]
response = client.beta.messages.create(
    betas=["compact-2026-01-12"],
    model="claude-opus-5-6",
    max_tokens=16000,
    messages=messages,
    context_management={"edits": [{"type": "compact_20260112"}]},
)
messages.append({"role": "assistant", "content": response.content})
messages.append({"role": "user", "content": "Now add error handling"})

response = client.beta.messages.create(
    betas=["compact-2026-01-12"],
    model="claude-opus-5-6",
    max_tokens=16000,
    messages=messages,
    context_management={"edits": [{"type": "compact_20260112"}]},
)
```